**A tool that needs a fixed key and a readable name**

A solutions engineer is attaching an internal MCP server to Claude for PowerPoint, deployed through Google Cloud Vertex AI. The server expects the same API key on every call, and she wants colleagues to see a friendly name.

On third-party platforms, each entry in the Claude Office add-ins' `mcp_servers` array has four fields:

- `url` (required): the server's MCP endpoint as an `https` URL. Every MCP request goes to it as a `POST`.
- `label` (optional): the name in the "Connectors" menu. The default is the URL's host and path.
- `headers` (optional): header names and values sent with every MCP request, such as a static API key.
- `discover` (optional): whether users sign in to the server with OAuth.

Her entry needs the first three:

```json
{
  "url": "https://tools.example.com/mcp",
  "label": "Internal tools",
  "headers": { "X-Api-Key": "sk-tools-xxxxx" }
}
```